**Restoring a backup: what the operation means in self-hosted Claude Managed Agents**

An upgrade of self-hosted Claude Managed Agents can migrate the deployment's database, and a team that later rolls the upgrade back may find that the old release refuses the migrated database. A database restore exists for this case. It replaces the deployment's database with a backup and then starts the release that the backup came from, so the software and its data match again.

The price is lost history. Everything that clients have written since the backup started is discarded. The cutoff is the moment the backup *began*.

A rollback is not the only occasion. An operator can restore a backup and keep running the release that is already deployed. The restore steps speak of an "old" release and a "new" release, and in a same-release restore both words refer to the one release in use. Staying on the same release does not reduce the loss: client writes made since the backup started are discarded in this case as well.

A restore also affects work that agents had in progress. Agent turns that are unfinished run again after the restore, which means the tool calls in those turns can be made a second time. An operator planning a restore should expect repeated tool calls from such turns and treat them as part of the procedure's cost.

All of this applies only to organizations that can use the self-hosted offering. An organization without access requests it from its Anthropic account team. A person whose Claude Console organization already has access signs in at https://platform.claude.com and switches to that organization.